Plans and reviews need a short way to refer to a requirement, so Claude's example spec numbers them:

```markdown
- R2. Status is one of four states: received, in review, approved, paid.
```

Around that requirements list sit a design part, a table of how each constraint in the intent is met, the intent's open questions, and areas of concern that each end with an owner such as "Owner: security." A header states the originating intent.md request file, the status and the skills applied. This is the layout of the sample spec.md in Claude Academy's AI-native SDLC playbook.